Buyers at a restaurant supply company receive long vendor catalogs as PDFs and want a brief overview of each. The developer's first C# draft sets the user message content to a plain string, which leaves no place to put the file next to the instruction.

In the Claude C# SDK, a user message's `Content` can be a `List<ContentBlockParam>`, a list of content blocks of different kinds. The PDF goes in as a `DocumentBlockParam` and the instruction as a `TextBlockParam`, side by side in the same message:

```csharp
new UserMessageParam {
    Content = new List<ContentBlockParam> {
        new DocumentBlockParam { Source = new Base64PdfSource { Data = base64String } },
        new TextBlockParam { Text = "Summarize this PDF" },
    },
}
```

Here `base64String` is the catalog file encoded as base64. `Base64PdfSource` fills in its own type and media type, so `Data` is all it needs.